For a data-cleaning experiment, a graduate student named Wei swapped out Claude Code's usual instructions for a one-line persona. The next day he wanted the ordinary coding assistant back in that same conversation, so he reopened it and left the option off.

```bash
claude --system-prompt "You are a Python expert"
claude --continue
```

Dropping the flag does not clear the persona immediately. By default, Claude Code records the system prompt on a conversation's first request and keeps sending that version after `--continue` or `--resume`. A later launch with no system prompt flags counts as a change like any other, and it lands only once the conversation is compacted or a new conversation begins.

Wei can get the default prompt by running plain `claude`, which starts a new conversation. Otherwise the persona stays until compaction, unless he passes `--system-prompt-snapshot off` (v2.1.257 or later) to have the prompt rebuilt on every request.